`st.chat_message(message["role"])` and `st.markdown(message["content"])` render one stored message in the Python Streamlit app of Anthropic's Claude customer support example. The two calls run only for messages whose content is a string:

```python
for message in st.session_state.messages[2:]:
    # ignore tool use blocks
    if isinstance(message["content"], str):
        with st.chat_message(message["role"]):
            st.markdown(message["content"])
```

Because of the `isinstance` condition, tool use blocks remain in the history and stay out of the visible chat.